**Which matters more for getting Claude Sonnet 5.5 to use its advisor: the system prompt or the effort level?**

In Anthropic's one small check, effort made the larger difference. The advisor tool lets a working model consult a second model, and its documentation suggests a system prompt for coding tasks. On September 24, 2026, Anthropic tested Claude Sonnet 5.5 with a Claude Opus 5.5 advisor on 20 SWE-bench Pro problems, one attempt each:

| Effort | Without the prompt | With the prompt |
| --- | --- | --- |
| `high` (default) | 0 of 20 | 0 of 20 |
| `xhigh` | 3 of 20 | 4 of 20 |

Adding the prompt changed nothing at `high` and added one problem at `xhigh`. Don't count on that prompt alone to make Claude Sonnet 5.5 consult.